**What does the settings file that the plugin-dev example command writes actually contain?**

Anthropic's plugin-dev toolkit includes the example command create-settings-command.md, which writes `.claude/my-plugin.local.md` from this template:

```markdown
---
enabled: <true if Yes, false if No>
validation_mode: <strict, standard, or lenient>
max_file_size: 1000000
notify_on_errors: true
---

# Plugin Configuration

Your plugin is configured with <mode> validation mode.

To modify settings, edit this file and restart Claude Code.
```

The YAML frontmatter at the top holds four fields. Two come from the user's answers: `enabled` is true for Yes and false for No, and `validation_mode` is strict, standard or lenient. The template fills `max_file_size` and `notify_on_errors` with set values. Below that, a markdown body describes the configuration and explains how to change it.